Priyanka manages facilities for a coworking space whose wiki already holds two conflicting pages on issuing desk keys. She wants a fresh write-up without adding a third. The `/process-doc` skill in Anthropic's Operations plugin addresses this when a knowledge base connector is connected. The skill refers to that connector by the placeholder `~~knowledge base`. With it connected, the skill tells Claude to search for existing process documentation so that it can update what is there rather than duplicate it. It also tells Claude to publish the completed standard operating procedure (SOP) to the user's wiki. Both actions depend on the connection. The command also works standalone, from the context and details Priyanka provides herself, and the plugin's CONNECTORS.md file is where the skill points for checking which tools are connected.